The regular setup for Enterprise Frontier Safeguards (EFS, in beta) on Google Cloud's Agent Platform is the wrong path for one kind of company: the kind that intends to offer EFS to its own customers. A vendor in that position should set the standard Agent Platform instructions aside and work through a different procedure, the Google Cloud setup steps for platforms.